Banks and fintechs that want to automate fraud detection, document verification, and risk analysis are the customers for a set of tools called AI Risk Agents. The agents run on Claude, and Anthropic's case study lists the Claude Platform as the product behind them. The company that makes them is Inscribe, which that case study classifies as a small North American business in the financial services industry.